**What policy-monitor does and what it leaves to others**

The policy-monitor skill of the AI Governance plugin (`ai-governance-legal`) looks for drift between an organization's AI policy and its actual AI practice. It has a weekly sweep of saved outputs and a direct query mode for a proposed practice. Several neighboring jobs fall outside it.

| Job | What the skill does | Who or what does the rest |
|---|---|---|
| Changing the AI policy | Drafts suggested language and flags decisions | A human reviews and approves every change |
| Changing the use case registry | Flags registry gaps and drafts entries | A human reviews entries before they are added |
| Tracking incoming regulations | Nothing; it monitors internal practice drift, not external legal changes | The `reg-gap-analysis` skill |
| Running on a schedule | Is designed for a recurring weekly sweep | The user's own scheduler, through a recurring reminder |
| Saving outputs | Does not enforce it | The team saves them to the configured folder |

Two rows need more detail. Scheduled execution requires a scheduled-tasks integration that is not bundled with the plugin, so the user sets a reminder to run `/ai-governance-legal:policy-monitor` weekly. After a sweep, the Last policy sweep and `gaps_found` fields in `## Outputs` change only once the human has acknowledged the results.

On inputs, the sweep reads structured outputs in the configured folder and nothing else. Email, Slack and informal decisions are not read. AI impact assessments (AIAs) and triage results that were never saved there won't be found. Direct query mode differs on this point, since it works without saved outputs.